`id` and `tunnel_id` are the two identifier fields of `BetaTunnelCertificate`, the object that represents a CA certificate attached to a tunnel in the Claude API's Tunnels API (research preview). The string in `id` uniquely identifies the certificate itself and carries the prefix `tcrt_`. The string in `tunnel_id` is the ID of the tunnel that the certificate is registered against.